**Q: I keep hearing that Anthropic has some kind of training site. Is it one of those paid certification programs?**

The site is Claude Academy, at academy.claude.com, and its material is free. Anthropic's education team produces it in three forms: courses, tutorials, and use cases. The stated aim of Claude Academy is to help people learn to use AI safely, effectively, and with intention.

The material falls into two broad areas. One goes deeper on individual Anthropic products, such as Claude Code and Claude Platform. The other, called AI Fluency, deals with mindsets and mental models that hold up as models and features change.